No other Anthropic organization has used your AWS account, yet your Amazon S3 bucket fails the Enterprise Frontier Safeguards (beta) check "Another organization's External Storage". The remedy is a new bucket name with its own key and roles, and the same applies when the check fails again after retesting. Should the replacement fail in the same way, tell your Anthropic account team. Resuming through **Finish setup** would carry over the old bucket name and AWS account, so open **Connect storage** in the Claude Console to start again.